# Worked Example: From Launch Review to Impact Assessment

This example follows AI use cases through plugins from Anthropic's claude-for-legal repository, centering on the AI Governance plugin, `ai-governance-legal`.

**Step 1: the handoff.** A launch is under review in the product counsel plugin. When that plugin detects an AI component in the launch, it hands off to `/ai-governance-legal:use-case-triage` and `/ai-governance-legal:aia-generation`.

**Step 2: triage.** The triage command takes a description of the use case:

```
/ai-governance-legal:use-case-triage "Sales team wants to use AI to score leads automatically"
```

It returns a risk tier, a registry match or gap, required conditions, and whether an impact assessment is needed. The registry is what use cases are classified against as approved, conditional or never. The quality of triage is bounded by the quality of that registry, and for this reason the plugin's README tells users to get their red lines right in the setup interview, since those lines drive everything.

**Step 3: assessment.** An AI impact assessment (AIA) is requested the same way:

```
/ai-governance-legal:aia-generation "AI-powered resume screening for HR"
```

The document's format is taken from the seed assessment, the reference example that the team provided at setup. A team that provided none receives a baseline structure, and it can improve the format by re-running setup with a reference in hand.

**Step 4: a possible further handoff.** Should the assessment raise data protection issues, the AI governance plugin detects this and hands off to `/privacy-legal:pia-generation`, provided that plugin is installed. The same command, under the same condition, is the destination when the privacy plugin detects personal data in an AI use case.

Each output along the way is a draft for a lawyer to review, verify and decide on.